**Worked example: running a launch tracker as a shared Claude artifact**

Priya manages a product launch whose task list lives in a spreadsheet. She has asked Claude to build a tracker as a custom artifact, which is an interactive page Claude creates from scratch for a request and opens beside the conversation. Because she is on a paid plan, the tracker can save entries, meaning that what people type in is still there the next time anyone opens it.

*Filling it.* The new tracker is empty, so Priya attaches her spreadsheet in the conversation and writes, "Load these forty rows into the tracker."

*Sharing it.* She clicks Share and adds her four teammates by email. The other route would have been to share it with everyone in her organization and send out the link. Either way, the team views and edits one artifact.

*Opening it up for edits.* Newly added people start out able to comment. Priya wants these teammates, all in her organization, to add tasks and update existing ones, so she returns to Share and gives them more access.

*Working at the same time.* The team plans to update the tracker together during calls. Priya asks Claude to make each person's changes appear for the others as they happen, with no reload needed.

*Using what was saved.* Ahead of the weekly meeting she asks in the conversation, "Summarize what the team added this week." Claude can change the saved entries as well as answer questions about them, so when a new month begins she sends, "Clear last month's entries."